**Q: My understanding was that under zero data retention nothing from a Claude structured outputs request sticks around. Is that the full picture?**

There is one exception, which is why the feature's zero data retention (ZDR) eligibility is "qualified". Structured outputs have you send a JSON schema in `output_config.format` so that Claude's response follows it. Your prompts are not stored, and neither are Claude's outputs. The schema is the piece that is kept: it is cached for up to 24 hours, and that period is counted from the last time the schema was used. Separately, restrictions apply to Covered Models.